The endpoint in `ACTIONS_ID_TOKEN_REQUEST_URL` outlives the tokens it hands out. In a GitHub Actions job, it remains valid from start to finish, while each OIDC identity token it issues expires roughly 5 minutes after issuance. For Workload Identity Federation with the Claude API, where that identity token is exchanged for an Anthropic access token, any step of the job can therefore request a new JWT when it needs one.